**Q: Canary Data plugin for Claude: does the marketplace page list just the one tool?**

Yes. Under its Tools heading, the Canary Data listing on the Claude marketplace names a single tool, `new_accounting_issue`. Canary Data is the investment analysis plugin whose listing says it lets users generate new investment ideas and analyze any publicly traded business in depth within Claude, using proprietary Canary datasets, intelligence and synthesis. Although that description covers a broad range of investment work, `new_accounting_issue` is the only tool name that appears in the listing's Tools list.